# Decision guide: does the Claude apps gateway need an upgrade for Claude Desktop?

Several Claude Desktop features of the Claude apps gateway depend on the Claude Code version running on the gateway server. Match the need to the version before editing `gateway.yaml`.

**You want Claude Desktop to sign in and fetch configuration from the gateway.** The `/user/bootstrap` endpoint needs v2.1.203 or later. A version alone isn't enough: without a `desktop` key on the policy that matches the user, the endpoint returns 404.

**You want to set tool, egress or MCP keys under `desktop`.** `disabledBuiltinTools`, `coworkEgressAllowedHosts` and Claude Desktop's own `managedMcpServers` require v2.1.232 or later. The last of these takes an array, not an object.

**Your telemetry collector accepts only protobuf.** Run v2.1.261 or later. Earlier gateways told Claude Desktop to use `http/json` in every case, and protobuf-only collectors rejected the exports. From v2.1.261, Claude Desktop exports all signals as `http/protobuf`, switching them all to `http/json` when the policy's `env` gives that value to `OTEL_EXPORTER_OTLP_PROTOCOL` or a per-signal variant.

**You want blocked models hidden in Claude Desktop.** The gateway builds the model list from the policy's `availableModels`. Removing the models blocked by `deniedModels` or `availableModelsMatch: exact` takes v2.1.299 or later.

**The Code tab ignores the policy's `code` settings on a correctly configured machine.** Inspect the network path, because the cause can sit in front of the gateway. When a proxy there responds to `/managed/settings` with its own 404, Claude Desktop's Code tab starts without the `code` settings even though every condition for applying them is met.